# Worked example: a "run it again" button for a Managed Agents task

A developer adds a button to a Python app that repeats an earlier Claude Managed Agents task in a fresh session. The first attempt copies everything the app sent to the old session into `initial_events`, the list of events delivered at creation. The old log holds four events:

1. a `user.message` asking for a review
2. a `user.tool_confirmation`
3. a `user.custom_tool_result`
4. a `user.interrupt`

The create request is rejected. Events 2 and 3 are tool-result kinds, a group that also includes `user.tool_result`, and they cannot be seeded because the new session has no agent turn yet. Event 4 fails for a similar reason: there is no turn to stop.

The developer then looks for a half-made session holding the valid first message and finds none. Validation covers the list as a unit, so one failing event rejects the whole request and nothing is created.

Only the original instruction can be reused. The corrected call uses the Python SDK's `beta` namespace and creates the session with its first message attached:

```python
session = client.beta.sessions.create(
    agent=AGENT_ID,
    environment_id=ENVIRONMENT_ID,
    initial_events=[
        {"type": "user.message", "content": [{"type": "text", "text": "Review the auth module."}]},
    ],
)
```

The app also records the ID of each event it sends. The server does assign an ID to the seeded message, but `session` does not contain it, because the create response omits the events that were passed in. One more call reads them back:

```python
events = client.beta.sessions.events.list(session.id)
```